A developer trying Claude Managed Agents (beta) for the first time usually has no requirement about which machines execute the agent's tools. Without such a requirement, there is no reason to run a self-hosted sandbox on your own infrastructure. The option to start with needs no hosting, is the default, and is what the quickstart uses: the Anthropic-managed cloud environment.